**If our Cloud Storage bucket for EFS fails, wouldn't it be quicker to point the workspaces at a fresh bucket than to repair the old one?**

That can cost you data. With Enterprise Frontier Safeguards (EFS, in beta) on Google Cloud Storage, Anthropic retries failed writes of Sealed Safety Data, the encrypted prompts, responses, and model reasoning. To avoid losing that data, you need to do two things: restore the bucket within about 46 hours of the request, and keep each workspace on it.

Work to the 46-hour figure. Anthropic stops retrying by about 72 hours after the request and then deletes the data. Nobody can recover it, and it doesn't go to Anthropic-managed storage. Tell your Anthropic account team as soon as you notice the failure.